After a teammate copies a script to a machine where the expected login profile was never created, the outcome depends on the client. Current Anthropic SDKs for the Claude API stop with an error and try no other source, while the TypeScript and PHP SDKs before 1.0 pass over the missing profile. The Anthropic CLI (`ant`) has failed in the same situation since 2.17.0, unless `ANTHROPIC_API_KEY` or `ANTHROPIC_AUTH_TOKEN` is present. The setting behind all of these cases is `ANTHROPIC_PROFILE`, the environment variable that names the profile to use.